Centralized management for Claude changes a company's organization structure at enrollment. From then on, a parent organization sits above the company's Claude Enterprise organizations and its eligible Claude Platform organizations. The parent manages their domains, single sign-on, directory sync (SCIM) and related security settings. Anthropic warns that enrollment can't be undone.